**Q: So I get my brief from `/competitive-brief`, and then what? My VP won't read the long version, and sales will want something too.**

The follow-up step covers both audiences. Once the brief is generated, the competitive-brief skill in Anthropic's product-management plugin tells Claude to ask whether you want to dive deeper on any part of it, and then to offer four further pieces of work: a one-page summary for executives, sales battle cards for competitive deals, a "how to win against [competitor]" guide, and a monitoring plan for competitive moves. The one-page summary suits your VP, and the battle cards are aimed at competitive deals. These are offers, so you choose which ones Claude produces.